Core APIs and Communication are two groups of reference files in the `build-zoom-rest-api-app` skill of the partner-built Zoom plugin (anthropics/knowledge-work-plugins). Core APIs holds six files, on meetings, users, webinars, cloud recordings, reports and accounts: `meetings.md`, `users.md`, `webinars.md`, `recordings.md`, `reports.md` and `accounts.md`. Communication holds five, on Team Chat, chatbots, Zoom Phone, Zoom Mail and Zoom Calendar: `team-chat.md`, `chatbot.md`, `phone.md`, `mail.md` and `calendar.md`. All are under `references/`.